**`output_tokens` already includes thinking**

`output_tokens` in Claude API usage is the full output count, with thinking tokens as one portion of it. Adding `thinking_tokens` on top would count them twice. One run of a two-question inventory agent on Claude Opus 5.5 recorded 595 output tokens for the first turn, 99 of them thinking, and 733 for the second, 148 of them thinking. Thinking also has a second appearance: once it is in the conversation history, it returns as input on later requests.